A Claude Managed Agents session refers to an input file by a file ID, so data sitting on your disk needs an ID first. In Python you obtain one by opening the file for binary reading and passing the open handle to the beta Files method `client.beta.files.upload`:

```python
with open("data.csv", "rb") as f:
    file = client.beta.files.upload(
        file=f,
    )
file_id = file.id
```

Keep `file.id`, since it is the value that goes into the session's file resource when you create the session.